**Where Claude keeps workplace shorthand and names**

For Claude to understand a user's abbreviations, colleagues, projects and terms, that knowledge has to be stored somewhere. Anthropic's productivity plugin splits it across two tiers: deep storage goes in a directory called `memory/`, while working memory is held in the file `CLAUDE.md`. The plugin's README calls the feature workplace memory, and the skill responsible for it in the knowledge-work-plugins repository is named `memory-management`.